**Any way to check programmatically that a Claude model name is valid, or see what an alias points to?**

Use the Models API, which is part of the Claude API. It does three jobs. It lets you query which models are available, it validates model IDs, and it resolves a model alias (an alternate name for a model) to the canonical model ID behind it.

A typical use is a startup check: if your service reads its model name from configuration, validate that name through the Models API before taking traffic, and log the canonical ID so you know which model an alias resolved to. The Models API has been available without a beta header since December 17, 2024.